A C# tool works out how to load pallets into freight containers with the Claude API. Small orders get a tidy plan. On large mixed orders the plan stops mid-sentence, and sometimes no plan comes back at all.

The output limit is being spent on reasoning. Thinking, the work Claude does before it answers, counts toward `max_tokens`, and long thinking can use all of it before the answer starts. The field's name depends on the SDK language: `MaxTokens` in C# and Go, `maxTokens` in PHP, and `.maxTokens()` in Java.

There are two remedies. The developer can raise `MaxTokens` so that the thinking and the loading plan both fit. Or the developer can lower effort, the control for how readily and how deeply Claude thinks, which leaves more of the existing limit for the plan itself.